A fleet-maintenance app helps trucking companies summarize repair logs with Claude. One customer complains that their company is missing from the list when they try to take over payment for the usage, and is unsure whether the unfamiliar web address is legitimate.

The customer is looking at the approval page for Linked billing, a beta feature of Claude Platform OAuth through which a customer's Claude organization pays for an app's Claude API usage. Anthropic hosts that page on `auth.claude.com`, so the address is expected. The page works with whichever Claude account is currently signed in to the browser, and it offers only the Claude organizations of that account. When the company doesn't appear, the first check is the signed-in account. The page displays it and lets the person switch.